A price comparison agent for camera gear answers mostly from its own database and only sometimes needs to browse a shop's website. The developer put `defer_loading` at the top of the browsing entry, as she does for custom tools, and the Claude API rejected the request.

Toolsets work differently under the tool search tool, which is available on Claude 4.5 and later models. The browser use toolset (`browser_toolset_20260801`) and the computer use toolset (`computer_toolset_20260801`) each bundle several member tools. For these, `defer_loading` is set for each member inside the entry's `configs` object. Setting it on the entry itself gets the request rejected.

Members also cannot be split between deferred and loaded. A toolset defers and expands as a unit, so `defer_loading` has to resolve to one value across all enabled members. Once Claude finds the toolset through search, all enabled members load together.